**`schema_enforcement_failed` stop reason**

`schema_enforcement_failed` is a stop reason in the Claude API that can appear with strict tool use, where `strict: true` holds a tool's inputs to its JSON Schema. On models later than Claude 5.5, a strict call that doesn't match its schema, or that names a client tool missing from the request, ends the response with this value in rare cases. Discard the response, and run none of the tool calls that it contains.